Marcus, a revenue operations analyst, distrusts AI answers about companies. He has seen assistants produce plausible paragraphs that could describe any firm, and he asks what Claude's answers would rest on if his team connected it to their sales data provider.

For the ZoomInfo plugin, the listing in the Claude plugin marketplace gives a direct reply: Claude works from ZoomInfo's resolved context graph. The listing presents this as the reason answers are "grounded in your live B2B reality, not generic guesses," where B2B means business-to-business selling. That is the listing's claim about how the plugin behaves.

In practice, Marcus would connect Claude Code or Claude Cowork to the hosted ZoomInfo MCP server, sign in with a ZoomInfo account through his browser, and ask something like "Enrich jane@acme.com with a verified title, phone, and company."